Status `409` signals a forbidden overlap between credentials inside a single Claude Tag Bundle. The Claude Tag API, in beta for Claude Enterprise organizations only, returns it on an add or an update in two situations. In the first, the credential's hosts and path prefixes are exactly those of another credential that isn't read-only, regardless of ordering. In the second, the credential covers a host already covered by a read-only credential (one that the API can read but can't change), and differing paths don't help.